**Q: I've built a retry loop around my Zoom meeting bot's join call, and I assume every join failure can go through it until something works. Any reason not to?**

There is: two join errors should end the attempt. According to the Meeting SDK Bot (Linux) guide in the partner-built Zoom plugin (anthropics/knowledge-work-plugins repository), the bot should abort on these codes:

- `MEETING_FAIL_INCORRECT_MEETING_NUMBER` means the meeting ID is wrong. The guide classes it as a configuration error.
- `MEETING_FAIL_INVALID_TOKEN` means the OBF token is invalid or expired, so a new token is needed. OBF stands for "on behalf of," the token that lets the bot join for a particular Zoom user.

Other codes, such as `MEETING_FAIL_OBF_OWNER_NOT_IN_MEETING`, are marked for retry.